**Eleven identifiers for bucket verification failures**

A bucket verification failure for Claude on Google Cloud's Agent Platform is labeled with one of eleven identifiers. Three end in "mismatch": `grant_mismatch`, `label_mismatch` and `location_mismatch`. The other eight are `versioning`, `lifecycle_rules`, `encryption`, `deletion_policy`, `bucket_settings`, `kms_key_refused`, `probe_failed` and `project_not_verified`. The list can grow, so code that reads it should tolerate unknown strings. In the beta Google-managed project data controls of the Claude API, the identifier is the `check` field of a `failed_checks` entry.